**Q: Over HTTP my MCP client just fires a new-style request and falls back if it errors. I figured the same trick works over STDIO. Does it?**

It doesn't. According to SEP-2575, "Make MCP Stateless" (a Model Context Protocol proposal created 2025-06-18, status Final), a STDIO client cannot rely on a per-request error to detect the server's version. If your client supports both a new stateless version, which needs no initialization, and a legacy version that requires `initialize`, it SHOULD probe first with `server/discover`, the discovery RPC, to determine which version to use. The recommendation applies to clients that support both kinds of version. A client that supports only new-style versions has no need to probe.